**Q: Hitting rate limits while the Accounting Email Listener (claude-agent-sdk-demos, email-agent) labels a big batch of Gmail messages. Do I need to write throttling from scratch?**

You don't, because the Python script already pauses 0.5 seconds between labeling operations. If rate limits still occur, make that delay longer. The place to change it is the `run_once()` method in `accounting_email_listener.py`. To see your API quotas, check the Google Cloud Console, where you enabled the Gmail API for the project.